A backend developer at a travel startup knows that her gateway accepts traces at `https://gateway.example.com/otlp/v1/traces`. She is about to paste that whole address into the request that registers the gateway with the Claude API.

She should trim it first. When creating a telemetry destination (an OpenTelemetry endpoint that receives the organization's spans) with `POST /v1/organizations/telemetry_destinations`, `endpoint_url` is a base URL. A path prefix such as `/otlp` is allowed, but the per-signal path `/v1/traces` should be left off, because the Claude API appends it on delivery.

```json
{
  "endpoint_url": "https://gateway.example.com/otlp",
  "workspaces": {"type": "all"}
}
```

With this body, traces go to `/otlp/v1/traces` on her gateway, which is the address she started from. If her collector took traces on some other path, she would keep `endpoint_url` and also set `traces.endpoint_url` to the full traces URL.